Where Entra Conditional Access policies demand a compliant or managed device, or token protection, signing in through the OS identity broker can satisfy them. Claude Desktop on 3P selects this per MCP server: in a `managedMcpServers` entry with "Bring your own client" OAuth, the administrator sets `oauth.authFlow` to `broker`. The only other value is `browser`, which runs the Entra sign-in in the system browser and applies when the key is left unset.